**Troubleshooting: a storage region reads `failed` for Claude on Google Cloud's Agent Platform**

*Symptom.* You call the Claude API's beta endpoint `GET /v1/organizations/providers/google/projects/{project_number}/data_controls` with the `anthropic-beta` value `google-managed-data-controls-2026-09-01`, and a region in the `status` map of the `storage` control shows `"type": "failed"`.

*Meaning.* The region was verifying the Cloud Storage bucket that you configured and stopped retrying before the bucket passed.

*Diagnosis.* Open the region's `failed_checks` array, which lists the checks that the last reported attempt failed. Every entry is a `BetaGoogleManagedProjectStorageFailedCheck` with three fields:

- `check` names the check. Its values are `bucket_settings`, `deletion_policy`, `encryption`, `grant_mismatch`, `kms_key_refused`, `label_mismatch`, `lifecycle_rules`, `location_mismatch`, `probe_failed`, `project_not_verified` and `versioning`.
- `message` states what failed and, where you can fix it, what to change.
- `role` is set when the check concerns one of the accounts that Anthropic uses to reach the bucket. It gives that account's kind of access: `ingest`, `maintenance`, `media_erasure`, `read` or `verify`. On any other check it is `null`.

Anthropic may add values to both `check` and `role`, so an unfamiliar string can be a newly added value. The `message` field still tells you what went wrong.

*Fix.* Make the changes that the messages describe, then send the region a bucket again to restart verification. You do not need a new bucket, because the same one can be sent.

*Which bucket applies in the meantime.* The region's `effective_bucket` field answers this. If the bucket that failed was a replacement, the field shows the previous bucket. It is `null` when the region applies no bucket.